**Q: Does Anthropic's investment guide say anything for people trading event contracts, or are we lumped in with everyone else?**

Event contracts have their own entry in Anthropic's guide "The AI Investment Firm," as one of the nine strategies on its "Key implementations by strategy" page. The guide recommends that these firms start with Claude on contract resolution, cross-venue pricing and newsflow. It names one process as distinctive to them: reading each contract's rules and its resolution source, the source by which the contract is resolved. The guide's separate team pages apply to event contracts firms too, since they are written for every kind of firm.